Guessing that live security results just add a prefix, a developer at a stock-photo agency builds the expected value by putting `attested_` in front of the logged status. It works for most sign-offs, then raises false alarms on some accepted risks and expects a value for failed controls that pairs with nothing.

The Compliance API pairs the `status` of an Activity Feed attestation activity with the `status` in the Security posture response like this, while the attestation is in effect:

```python
PAIRED_STATUS = {
    "completed": {"attested_completed"},
    "accepted_risk": {"attested_accepted_risk", "failed_check_accepted_risk"},
    "control_failed": set(),
}
```

An accepted risk pairs with either of two response values. Nothing pairs with `control_failed`. An explicit lookup like this Python table replaces the prefix trick, and it applies only to attestations that are in effect.